Picking a workspace for a federated token works differently in the `ant` CLI than in the Anthropic SDK. The SDK reads `ANTHROPIC_WORKSPACE_ID` from the environment, but `ant` running without a profile leaves that variable out of the Workload Identity Federation exchange. CLI users take two steps instead. They put the `wrkspc_...` ID into a federation profile (a named configuration file) under `workspace_id`, and they give that profile's name to `ANTHROPIC_PROFILE`.